`resp.Content` is traversed two times in Anthropic's sample manual tool loop for the Claude Go SDK. The first traversal runs for every response and prints each `anthropic.TextBlock`. The second runs only once the stop reason is confirmed as `tool_use`, and it handles each `anthropic.ToolUseBlock`. Because printing precedes the stop-reason checks, text from paused and final responses is shown as well.

```go
for _, block := range resp.Content {
    if text, ok := block.AsAny().(anthropic.TextBlock); ok {
        fmt.Println(text.Text)
    }
}
// pause_turn check here
if resp.StopReason != anthropic.StopReasonToolUse {
    break
}
for _, block := range resp.Content {
    // handle anthropic.ToolUseBlock
}
```